An admin sign-in is a run of `ant auth login` in which the `ant` CLI, the command-line tool for the Claude API, also obtains the `org:admin` scope. The credential that results can make changes anywhere in your organization. A regular sign-in is narrower and operates inside one workspace only. The scope is restricted by role: a person who lacks the admin role in the organization can't sign in with `org:admin`.

```bash
ant auth login --profile admin --admin
```